**Q: We'd like developers to keep using Code in Claude Desktop on 3P, but only on our remote dev servers, never on their laptops. Some of them use WSL. Is there a setting for that, and does it stop everything local?**

Set the boolean `disableDesktopLocalSessions` ("Disable local Code sessions", since version 2.42304.0) to `true` in the managed configuration. It turns off Code sessions that run on the device, and WSL counts as the device. Code then offers only remote environments such as SSH, and SSH hosts must be allowed in `sshHostAllowlist`.

It doesn't stop everything local. Chats and tasks in Claude Desktop on 3P still run on the device, and Claude Code started from a terminal ignores this key.